Consider a team that replaced its agent token signing key after a leak and now needs to return a self-hosted Claude Managed Agents server to the previous release. That release will start from its old values files or Compose directory. Should these still contain or reference the earlier agent identity key, the team first substitutes the current key and its files. One more setting then needs attention, since its outdated list could restore the leaked key to the published set: `published_key_files` has to match the settings now in use.